The Claude Opus 4.8 to Claude Opus 5 migration was measured in Anthropic's support-desk evaluation, reported August 8, 2026, both with and without a prompt audit, which strips out patterns written for the older model. With the system prompts unchanged, Claude Opus 5 cost 36% more per ticket than Claude Opus 4.8 at the same accuracy. After the audit, Claude Opus 5 cost 14% less than it had on the unaudited prompts, and it resolved 97% of tickets correctly rather than 92%. The 95% confidence interval for that accuracy gain is 3 to 8 points.